**Q: I assumed Claude Duet only handles light admin like booking meetings. Can it take on anything bigger?**

It goes well beyond light admin. Anthropic says users can hand Claude Duet, its app where Claude works as a proactive agent, tasks "of all shapes." Scheduling meetings is the company's example of the simple, administrative end of that range. At the complex end, Anthropic lists building dashboards with dozens of tools, creating financial or sales forecasts, prototyping, and building web apps. Both kinds of work start the same way: the user messages Claude Duet by typing or voice in one ongoing thread, whether the request is a quick reply or a weeklong project.